**Q: I've heard Intercom's Fin resolves 86% of support conversations as soon as you switch it on. Is that the number to plan around?**

That mixes up two figures. Anthropic's guide "Building effective AI agents" says Intercom's Fin AI agent, which is powered by Claude, achieves resolution rates of *up to* 86%, with human-quality responses, across over 25,000 customers. That 86% is the upper end. The out-of-the-box figure in the guide, meaning before any customization, is an average resolution rate of 51%. So for an uncustomized deployment, 51% is the reported number that applies.